**Q: Our company uses Claude on a Team plan, and a colleague told me to ask "the internal help contact" about getting a seat. Who is that supposed to be?**

It's a person or team inside your own organization. In Claude, the internal help contact is whoever members should reach about access, seats, and features that the organization manages, so a seat request is the kind of question it's meant for. The contact might be one administrator or a group such as the IT help desk.

On Team and Enterprise plans, a Primary Owner or Owner sets it. Look in Settings > Account for "Your organization's help contact." If your organization hasn't set one, you'll find your Primary Owner's name and email instead. The contact doesn't appear in the Claude mobile apps.